**Checking why a local project thread paused or stopped**

A task that a Claude Code project (public beta) runs on your own computer reacts differently to sleep and to quitting. Sleep pauses the thread for as long as the machine is asleep. Quitting the Claude desktop app or the `claude remote-control` process stops it. To check the connection state while the thread runs, to find out which folder it's working in, or to disconnect on purpose, use the laptop icon in the thread's header.